Which column should link Claude activity to the staff directory? A developer at a staffing agency, where recruiters' names and addresses change regularly, is about to match on email because it is easy to read.

For correlating Compliance API activities in a security information and event management (SIEM) system, the primary join key is `actor.user_id`, matched to the identity provider's stable user identifier. It is an opaque value that stays consistent across every Compliance API endpoint and activity payload, and it does not change when a user's email or display name changes.

`actor.email_address` is the fallback: join it to directory email when a stable ID is unavailable.

Both fields are present when `actor.type` is `user_actor`. The mapping code should read that discriminator first and attempt the directory join only for user actors.